Filling the `claims`, `claim_lines` and `claim_dx` tables from clearinghouse files means reading loop 2300, loop 2400 SV1/SV2 and HI respectively, which is the job of an `ingest.js` converter. A single recent 837P or 837I file is what Claude requests to start with; running `head -c 50k file.x12` shows its ISA/GS/ST envelope and its claim, line and diagnosis loops. This handling of X12 837 data is laid out in LOAD-CLAIMS, part of the fraud-detection skill in anthropics/healthcare.